**Shared Spaces tag (Zoom Team Chat API)**

Shared Spaces is one of the tags, or operation groups, of the Zoom Team Chat API. According to the Team Chat reference in the Zoom plugin (anthropics/knowledge-work-plugins), it has 13 operations, all under `/chat/spaces`. They cover the spaces themselves along with each space's admins, channels, members and owner. These are the paths involved:

```
/chat/spaces
/chat/spaces/{spaceId}
/chat/spaces/{spaceId}/admins
/chat/spaces/{spaceId}/channels
/chat/spaces/{spaceId}/members
/chat/spaces/{spaceId}/owner
```